Computer use in Claude Code needs no extra activation in a Team or Enterprise organization that already has computer use turned on. Computer use is the capability through which a user directs Claude to click and type in desktop apps the user approves. Anthropic stated this on December 4, 2026, when the Claude Code feature was in beta and rolling out gradually to eligible organizations.